**Q: Surely reruns are only for suspicious passes? In my Claude cost search I treat every fail as final and raise the effort.**

Not every fail is final. In the model tier × effort walk, a fail normally sends you right, to the same model at higher effort. When the score falls short of the quality floor by less than the noise bar (the run-to-run variation from your baseline repeats), re-test the cell before stepping right on its account.

A false fail is the cheaper error compared with a false pass, because it only moves the walk one cell right. That cell costs more, though, so the near miss gets its second run first.